Deepak moderates an internal help channel in Slack, where employees ask about printers and laptops. New hires post their questions without tagging Claude and then wonder why it stays silent. Across the company, a sales manager has the opposite complaint: Claude chimes in on conversations where nobody called it.

Both cases come down to one Claude Tag control. **How Claude participates**, found on a channel's Configure page on claude.ai, decides whether Claude replies in that channel without an @-mention.

Deepak clicks **Configure** in the footer of a Claude reply in his channel, or sends `@Claude !configure` there to get the link, and changes **How Claude participates**. The page covers one channel, so the sales manager adjusts hers separately. Channel members can make this change unless an admin restricts editing.